Two hours remain before a private equity vice president must circulate a buyout model, and the review of the workbook has turned up dozens of comments. He cannot handle them all and wants to know which ones matter most.

Findings from the audit-xls skill arrive already graded. This skill, in the earnings-reviewer plugin of Anthropic's anthropics/financial-services repository on GitHub, instructs Claude to audit spreadsheets and to give each finding one of three severity levels: Critical, Warning or Info. The grade appears in the Severity column of the findings table.

Critical marks wrong output, such as a balance sheet that doesn't balance. Warning marks something risky, such as a hardcode, meaning a number typed in where a cell reference belongs. Info covers style and best practice, such as layout. The vice president can read the Critical rows first, then the Warning rows, then Info.